Sending a letter to a data subject commits the controller to a position, and it may also waive exemptions or start a regulator's clock. A licensed attorney consequently reviews, edits and approves each draft first. The letters go outside the organization, so the attorney work-product header is left off them and placed only on the separate internal material: notes, logs and exemption analyses. These handling rules apply to both the acknowledgment and the substantive response drafted by `dsar-response`, the Data Subject Access Request skill in the privacy-legal plugin of Anthropic's claude-for-legal repository.